Two declined requests on Claude Platform are not necessarily the same kind of refusal, and they may call for different handling. What tells them apart is a value, one of several, known as the refusal category. Questions such as "what falls under this value?", "which Claude models can send it back?" and "what should my code do about it?" are answered value by value in Anthropic's documentation of refusal categories.